Where does the session ID go when Go code asks for the files of a single Claude Managed Agents (beta) session? It is not a positional argument of the listing call. The Anthropic Go SDK expects it inside the params struct, wrapped with `anthropic.String`, next to the managed-agents beta `anthropic.AnthropicBetaManagedAgents2026_04_01` in the `Betas` slice. The struct is `anthropic.BetaFileListParams`, and the field that narrows the listing to the session is `ScopeID`.

```go
files := client.Beta.Files.ListAutoPaging(ctx, anthropic.BetaFileListParams{
    ScopeID: anthropic.String(session.ID),
    Betas:   []anthropic.AnthropicBeta{anthropic.AnthropicBetaManagedAgents2026_04_01},
})
```